A script written for a Claude Console organization that adds workspace members or deactivates API keys won't carry over to a Claude Enterprise (claude.ai) organization. Neither will calls for workspaces, service accounts or federation. Among the core Admin API endpoints, Enterprise can use only those for members, invites and organization info. The credential differs too: an Enterprise organization creates its key in claude.ai, and that key is the Enterprise Admin API key.